Rosa manages IT for a logistics company on a Claude Enterprise plan. A dispatcher asks why he can use one Jira tool freely while another asks for approval every time, and Rosa wants a reliable order in which to check things.

For members whose role is set to "Custom," access to a connector (a connected app such as Jira or Slack) or to one of its tools is evaluated in four layers, in this order:

1. The role grant, where each connector or tool is set to "Always allow," "Always ask," or "Blocked."
2. The combination across all of the member's custom roles.
3. The organization-wide tool policy.
4. The member's own setting in their personal approval menu.

Rosa can walk the same path. She starts on the Connectors tab of the role editor, compares the dispatcher's other roles, checks Organization settings > Connectors, and finishes with his personal setting.